**Code review: a Claude Code plugin before release**

These comments cover a marketplace plugin for Claude Code that was written on Windows.

**1. The hook runs in shell form.** Its command is `./scripts/notify.sh ${user_config.webhook_url}`, where `${user_config.webhook_url}` is a plugin option. Claude Code v2.1.207 and later won't start this hook, since a shell would re-parse the value. Please use exec form, which passes the option as one argument without a shell:

```json
{"command": "./scripts/notify.sh", "args": ["${user_config.webhook_url}"]}
```

Reading `$CLAUDE_PLUGIN_OPTION_<KEY>` inside the script and dropping the placeholder would also work.

**2. The MCP `headersHelper` command references `${user_config.*}`.** Claude Code refuses this for the same reason. The server's `headers` field isn't shell-parsed, so the placeholder can go there. If the helper script needs the value, have it read the value itself, for example from a variable set in the server's `"env"` block.

**3. The `commands` path is `./commands\deploy.md`.** This loads on Windows, which is why your test passed. On macOS and Linux, Claude Code rejects a component path with a backslash anywhere in it, even one that stays inside the plugin, and reports `path escapes plugin directory`. Write `./commands/deploy.md`.

**4. Another component path is `../shared-utils`.** Claude Code rejects a path that points outside the plugin as written. An arbitrary symlink isn't a workaround: a link leading outside the plugin is also rejected unless the marketplace symlink rules allow it, and the message then adds where the path resolves. Because these files are shared with a sibling plugin in the same marketplace, create a symlink inside this plugin's directory that follows those rules.